**Claude Sonnet 5.5 and repeated operator reminders**

Claude Sonnet 5.5 can ignore the operator's own instructions and reminders as a prompt injection if they come after every tool result. The operator is the developer whose application calls the Claude API. This affects turn-scoped system messages, the one-turn reminders set with `clear_at: "next_user_message"` and sent with the beta header `mid-conversation-system-clear-at-2026-08-21`. On Claude Sonnet 5.5, an application should not attach such a reminder after each tool result in a tool loop.